# Comparison: Zoom's Meeting and Webinar Dashboard Scopes

Zoom's classic OAuth scopes are named permissions, each tied to a set of APIs. The classic-scopes reference in the partner-built Zoom plugin for Claude (anthropics/knowledge-work-plugins) records one Dashboard scope for meetings and a parallel one for webinars. The scope `dashboard_meetings:read:admin` views all users' meetings information on the Dashboard, and `dashboard_webinars:read:admin` views all users' webinar information there. Each has eight associated APIs, which pair up by purpose. QoS in the names stands for quality of service.

| Purpose | `dashboard_meetings:read:admin` | `dashboard_webinars:read:admin` |
|---|---|---|
| Listing | List meetings | List webinars |
| Details | Get meeting details | Get webinar details |
| Participants | List meeting participants | Get webinar participants |
| One participant's QoS | Get meeting participant QoS | Get webinar participant QoS |
| QoS list | List meeting participants QoS | List webinar participant QoS |
| QoS summary | List meeting participants QoS Summary | List webinar participants QoS Summary |
| Sharing and recording | Get meeting sharing/recording details | Get webinar sharing/recording details |
| Feedback | Get post meeting feedback | Get post webinar feedback |

The wording is not perfectly symmetrical. The meetings API for participants begins with "List", whereas the webinar one begins with "Get".

All sixteen APIs also appear under the broader `dashboard:read:admin`, whose description is "View Dashboard data". That scope reaches beyond both columns of the table. It adds meeting quality scores, client feedback and satisfaction, client versions, chat metrics, CRC port usage, and the details and issues of Zoom Rooms. Get meeting quality scores is therefore found under the broad scope but not under `dashboard_meetings:read:admin`.